Credentials from `ant auth login`, the sign-in command of the Claude API's `ant` command-line tool, are shared by two consumers: the CLI itself and the Anthropic SDK. Both pick them up automatically after sign-in. In the Python SDK, for instance, the client can be created with no arguments:

```python
import anthropic

client = anthropic.Anthropic()
```

There is one exception. The automatic use of the sign-in holds only while the `ANTHROPIC_API_KEY` environment variable is not set.